Asked for a per-piece price on 200 parts, a finishing shop wrote back "$410 for 200." The buyer, lining this up against other offers, wonders whether to divide it out and rank the result.

Anthropic's claude-for-manufacturing plugin settles this in its supplier-bid contract. A bid holds price breaks, one per quantity, and a lot price leaves the unit price empty:

```yaml
breaks:
  - quantity: 200
    uom: each
    unit_price: null
    as_quoted: "$410 for 200"
```

When `breaks[].unit_price` is null, the comparison in the `supplier-quote-request` skill prints "not quoted per unit" in that cell, with the `as_quoted` text beside it. The bid is not ranked at that break, and the price never appears as 0. Records carry only what the supplier stated. The comparison may show the division labelled "derived from a lot price, not quoted," and it never ranks on that figure.